**Private git marketplaces in Claude Code**

A private git repository can serve as a Claude Code plugin marketplace, provided every user has read access to it. Claude Code clones a git-based marketplace by running git on the user's own machine. The clone relies on stored credentials and shows no prompts. Where users have no account on the git host, the administrator should use a seed instead.